**The Infor plugin for Claude is read-only, correct? Lookups and nothing else?**

No, the Infor plugin is described as changing things in Infor M3 as well as reading from it. Its listing on the Claude marketplace names four corrective actions: creating orders, releasing purchase orders, confirming shipments and adjusting inventory. The listing frames these as the step that follows diagnosis, after Claude has traced how a purchasing or production issue affects customer orders and other dependent orders. It also states that actions are taken within the user's own Infor permissions.